**When a cloud thread needs an internal API, a private registry, or a token**

A cloud thread in a Claude Code project may have to call an internal API, install from a private package registry, or use a token that normally lives on your computer. Editing the project is not the fix for these needs. The thing to change is the cloud environment that the threads run in, specifically its network access, its network secrets, and its setup scripts. This applies to Projects, a public beta on Pro, Max, Ultra, Team, and Enterprise plans.